**`type` vs `display` in the `thinking` parameter**

*Two keys. What does each one control?*

In a Claude API request, `type` picks the kind of thinking, and `display` affects what the returned thinking blocks contain. Anthropic's Python inventory agent on `claude-opus-5-6` sets both:

```python
thinking={"type": "adaptive", "display": "summarized"}
```

The value `"adaptive"` selects adaptive thinking. The value `"summarized"` gives thinking blocks text that your program can print, which the Python SDK exposes as `block.thinking`:

```python
for block in response.content:
    if block.type == "thinking" and block.thinking:
        print(f"[thinking] {block.thinking}")
```

A response in a tool loop may still have no thinking block, because `claude-opus-5-6` can skip thinking when its next step is obvious.